**Removal from a role in the MCP project**

Removal is the revocation of a contributor role in the Model Context Protocol (MCP) project. A role may be revoked on two grounds: Code of Conduct violations or sustained non-participation. In either case the revocation follows appropriate review. Removal differs from stepping down, which a role-holder may choose for any reason.